Roughly 72 credits in image edits, on top of 3 R2V (reference-to-video) calls, is what a three-segment video can cost when no two segments share a prop or pose state. Each segment then may need its own nano-banana edit, three in all. A user who finds that too much can simplify the storyline, which is why the figure belongs in the plan summary. The QuickDesign skill's narrative-arc reference describes this as its worst case.